# Side by side: three Anthropic calls in EFS onboarding on Amazon Bedrock (Python SDK)

A platform that offers Enterprise Frontier Safeguards (EFS) to end customers through Amazon Bedrock makes three Anthropic API calls that each produce an ID. They differ in SDK support, beta value and ID prefix.

| Purpose | Python call | Beta value sent | ID prefix |
| --- | --- | --- | --- |
| Find the newest eligibility list | `client.beta.user_profiles.eligibility_lists.list` | none in the call below | `elst_` |
| Create the user profile | `client.beta.user_profiles.create` | `platform-efs-attestation-2026-11-05` | `uprof_` |
| Link project and profile | `client.post` | `user-profiles-bedrock-workspaces-2026-10-21` | `bewo_` |

The eligibility check matches the one on Claude Platform. Fetch the newest list's ID, download the list to your own systems, and search it for the end customer:

```python
page = client.beta.user_profiles.eligibility_lists.list(
    policy="efs_edc_20261119",
    limit=1,
)
```

The user profile identifies the end customer to Anthropic, and creating it attests that the customer is on that list:

```python
profile = client.beta.user_profiles.create(
    name="Example Co",
    policy_attestations={
        "efs_edc_20261119": {
            "type": "list",
            "eligibility_list_id": "elst_011CZkZEw1jJdr7oATSiWoB2",
        },
    },
    betas=["platform-efs-attestation-2026-11-05"],
)
```

Onboarding pauses here until Anthropic approves the profile.

The link between the customer's Bedrock project and the profile has no SDK method, so its beta value travels as a raw `anthropic-beta` header:

```python
link = client.post(
    f"/v1/user_profiles/{profile_id}/providers/aws/bedrock_workspaces",
    cast_to=object,
    body={
        "workspace_arn": "arn:aws:bedrock:us-east-1:123456789012:project/proj_abc123def456",
        "application_token": os.environ["APPLICATION_TOKEN"],
    },
    options={
        "headers": {"anthropic-beta": "user-profiles-bedrock-workspaces-2026-10-21"},
    },
)
```

The two beta values are different strings: the attestation value goes with profile creation and the workspaces value goes with the link.